Volunteers at a food bank built their donation-intake agent in the Claude Console. A new technical lead wants every prompt change reviewed in a pull request, and is about to retype the whole configuration into files by hand.

Retyping would backfire. `ant apply`, the CLI command that syncs repository files with Claude API resources, manages only what its lockfile lists, so a handwritten file describing the existing agent creates a second one. The route that works is the Console's **Export as code** option. The download includes its own `claude-lock.json`, the lockfile that records which resource ID belongs to each file.

The lead downloads the export, commits it with the lockfile, and runs `ant apply` on it. From then on, edits to those files update the resources the volunteers built in the Console. The command needs CLI version 1.30.0 or later.